Linux users who want Claude Code links to open in a particular terminal can set the `$TERMINAL` environment variable, which is consulted ahead of `x-terminal-emulator` and ahead of a fallback list of common emulators. Windows has its own ranking, with Windows Terminal at the top, PowerShell second and `cmd.exe` last. These are the selection rules of the handler that Claude Code registers for `claude-cli://` deep links.